A consultant sets up self-hosted Claude Managed Agents servers for two clients in one month: a hotel group and a dairy cooperative. Her usual notes say to register `http://127.0.0.1/callback` as the address that sign-in returns to, and neither client fits those notes.

The hotel group uses Microsoft Entra ID. Its application for terminal login gets the redirect URI `http://localhost/callback`, and developers add `-listen localhost:0` to `cma-server-admin login`.

The cooperative's provider requires the port in the redirect URI. There she registers a URI with a fixed port, such as `http://127.0.0.1:8123/callback`, and developers add `-listen 127.0.0.1:8123`.

| Provider | Redirect URI | Flag for `login` |
| --- | --- | --- |
| Microsoft Entra ID | `http://localhost/callback` | `-listen localhost:0` |
| Requires the port | `http://127.0.0.1:8123/callback` | `-listen 127.0.0.1:8123` |

The administrator registers the URI, and each developer supplies the flag.